An astronomy learning app holds long chats with students. Every new message resends the growing history, and the developer wants earlier turns reused while controlling exactly where the stored part ends.

Explicit cache breakpoints in the Claude Messages API's prompt caching do this. A breakpoint is a `cache_control` field on a content block. Put one on the system prompt block and, each turn, one on the final block of the final user message, whose `content` is passed as a list of blocks. In Python:

```python
client = anthropic.Anthropic()

response = client.messages.create(
    model="claude-opus-5-6",
    max_tokens=1024,
    system=[{"type": "text", "text": "...long system prompt",
             "cache_control": {"type": "ephemeral"}}],
    messages=[
        {"role": "user", "content": "Tell me about the solar system."},
        {"role": "assistant", "content": "It has eight planets..."},
        {"role": "user", "content": [
            {"type": "text", "text": "Tell me more about Mars.",
             "cache_control": {"type": "ephemeral"}},
        ]},
    ],
)
```

The API uses the longest previously cached sequence of blocks. Earlier turns aren't marked again, yet a request within 5 minutes still reads them from the cache.